A nurse who studies for certification exams on her Android phone subscribed to Claude through Google Play. After upgrading to the Claude Max plan mid-month, she saw the entire price charged and thought the unused part of her old plan had vanished. Then she noticed that her renewal date looked slightly later than expected.

Both observations are how upgrades work for Google Play subscribers. Upgrading through Google Play charges the full price of the new plan at the time of the upgrade. The unused value of the previous plan isn't lost; it is converted into extra days on the new plan. That is why her renewal date lands a few days later than a full month after the upgrade. Note also that mobile pricing for Max may differ from the $100 per month web price.